**The command clearly worked, I can read its output, but `content` in the result is just `[]`. What is that list supposed to hold?**

It holds returned files, and this command returned none. A `bash_code_execution_result` from the Claude API's code execution tool puts a successful command's output in `stdout` and sets `return_code` to 0. The `content` list gets one entry per file the command left at the top level of `$OUTPUT_DIR`, a new, empty directory given to each Bash call. Every entry carries a `file_id` for retrieving that file with the Files API.

Files written elsewhere stay in the container. Prompt Claude to copy them over and list the directory in the same command, since Claude doesn't receive the `content` list:

```bash
cp /tmp/summary.xlsx "$OUTPUT_DIR/" && ls "$OUTPUT_DIR"
```